After a failed overnight upload of its fixture-scheduling plugin, a regional football league's developer wants the alert to say plainly whether the build was saved. The script only knows that the server reported an error.

How much can be said depends on the response. For `POST /v1/organizations/plugins/{plugin_id}/versions`, the Plugins API for Claude Enterprise organizations separates two cases:

| Response | What it says about storage |
| --- | --- |
| `503` with `registration_pending` | The version was stored, but its registration did not complete. |
| Any other `5xx` | The version might have been stored. |

The alert can report "stored, registration incomplete" for the first case. For the second, including a `503` without `registration_pending`, it should report "unknown" until the script has found out. Finding out requires the plugin's `latest_version_id` as it stood before the upload, so the script has to record that value before it sends the files.